**Reusing the tool call's token for a file transfer with Claude**

When a file URL shares its scheme, host, and port with your connector's address, Claude can upload or download the file using the same `Authorization` header as the tool call. Two precautions apply. Point only to a URL that your MCP server's application itself serves, because a different application on that host would get the user's token. Then confirm that the token is from the user you issued the URL to. To request this behavior in the experimental `io.modelcontextprotocol/files` extension, set `credentials` to `"include"` on the target, the response object that locates the file.